To tune an overly strict rule about unreleased exhibition names, a museum's web developer wants to line up the Claude requests that were blocked with the rule that fired in his own database. He has been pairing them by nearest timestamp, which fails on busy mornings.

An exact join key exists. With Inference hooks, available only to Claude Enterprise organizations, Anthropic asks your AI security server (the HTTPS service you host) for an allow or deny verdict on each governed request. Every denial is recorded in the Activity Feed as a compliance activity named `inference_hooks_request_denied`, and it carries the `reference_id` that your server returned.

He should store each verdict with its `reference_id`, collect the `inference_hooks_request_denied` activities, and join on that value. One gap applies: while the circuit breaker is tripped by sustained webhook failures, no per-request Inference hooks activities are recorded.